**Can a rejected key still tell me its workspace?**

*One of our keys now returns 401 from the Claude API. I hoped to read `anthropic-workspace-id` off the error to see where the key came from, but it's not there. Bug?*

That's expected behavior. The `anthropic-workspace-id` header names the workspace that a credential resolved to, and a 401 means the request failed before authentication completed, so the header is omitted.

A second case leaves it out too: a credential that doesn't resolve to any workspace. Admin API requests are the standard example, since they operate at the organization level. Code that reads this header should treat it as optional and handle its absence in both situations, rather than assuming that every response includes a `wrkspc_` value.